A developer who works with a JavaScript data grid component and a headless spreadsheet calculation engine can find Claude skills for both in a single plugin, provided the grid is Handsontable DataGrid and the engine is HyperFormula. Those two products are the subjects of the plugin that the Claude marketplace lists under the name Handsontable Skills.